## Troubleshooting: a cloud upstream rejects Claude Code requests that pass through a gateway

**Symptom.** Developers reach your LLM gateway through `ANTHROPIC_BASE_URL`, the gateway forwards to Amazon Bedrock or Google Cloud's Agent Platform, and the upstream provider rejects requests.

**Likely cause.** A format mismatch is the common failure mode for gateways serving Claude Code. The format the client speaks determines what reaches the gateway, and the provider behind it may accept something different. In the Anthropic Messages format, Claude Code sends its full capability set even when the final destination is Bedrock or Agent Platform. When it speaks the Bedrock or Agent Platform format, it sends only the subset those providers accept.

**Check for aliases.** Look at the model ID in the failing requests. If it is a gateway alias or any other ID that Claude Code doesn't recognize, a client using the Anthropic Messages format includes everything current Claude models accept on the Claude API. That covers adaptive reasoning, effort and context management, which a Bedrock or Agent Platform upstream can reject.

**Fix 1: bridge in the gateway.** Closing the gap between what Claude Code sends and what the upstream accepts is the gateway's job. If you keep exposing the Anthropic Messages format, the gateway has to adapt each request for the upstream.

**Fix 2: remove the mismatch.** With Amazon Bedrock or Agent Platform behind the gateway, you can expose that provider's own format to clients in place of Anthropic Messages. Claude Code then sends only what the provider accepts, and the gateway has nothing to bridge.